While testing a pop-up that opens as soon as a phone rings, a developer for a car dealership finds that the identifier he chose for tracking the call isn't there yet. He had picked the one tied to the call's log entry.

The Smart Embed Event Contract, a reference in the Zoom plugin for Claude, explains the timing in its field-level reliability notes. In Zoom Smart Embed events, `callId` appears early in the call lifecycle, while `callLogId` appears in completion-oriented events. The two fields have similar names but show up at different stages.

His pop-up runs at the start of a call, so `callId` is the field to build it around. Logic that depends on `callLogId` belongs in the handlers for completion-oriented events, where the contract says that field appears.